**I detached our Google Cloud Storage bucket from every workspace, so it should be deletable now. Why do I still get `external_storage_in_use`?**

Detaching doesn't restore the ability to delete. For customer-owned storage in Enterprise Frontier Safeguards (beta), the Admin API deletes an External Storage, Anthropic's record of your bucket, only if no workspace has ever used it. Past use counts as much as current use.

After a workspace has used the bucket, the record's status stays `active` or `draining`, and the last detach doesn't change that. The delete therefore fails with `error.details.error_code` set to `external_storage_in_use`. The step to take is contacting your Anthropic account team.